If a task on a Mac requires Claude to launch applications and operate what is on the screen, the relevant Claude Code capability is called computer use. Two conditions apply: the operating system is macOS, and the account is on a supported plan. Browser tasks with logged-in sessions are covered by a separate integration, Chrome.